**Timestamp and actor fields on a federation rule**

`created_at`, `updated_at` and `archived_at` are the timestamp fields of a federation rule object in the example response of the Claude API's beta List Federation Rules endpoint (`GET /v1/organizations/federation_rules`). Each has a matching actor field: `created_by_actor_id`, `updated_by_actor_id` and `archived_by_actor_id`.

```json
"created_at": "2024-10-30T23:58:27.427722Z",
"created_by_actor_id": "created_by_actor_id",
"updated_at": "2024-10-30T23:58:27.427722Z",
"updated_by_actor_id": "updated_by_actor_id",
"archived_at": "2019-12-27T18:11:19.117Z",
"archived_by_actor_id": "archived_by_actor_id"
```